**Units of `amount` and `list_amount`**

`amount` and `list_amount` are the discounted and list-price cost fields returned by `GET /v1/organizations/analytics/cost` in Claude Platform's beta Usage and Cost Analytics API. Each is a decimal string with six decimal places, and the unit is cents. An `amount` of `"41280.000000"` therefore equals $412.80 USD. Code that displays dollars parses the string and divides by 100.